**A spreadsheet for testing strategies on a case**

To try out different strategies on a consulting case, a learner changes adjustable assumption cells in a scenario analysis. To see which findings should drive the recommendation, the learner reads a dashboard summary. Behind those sit a labeled sheet of extracted case metrics, calculation sheets covering margins, growth projections and profitability by business line, and pre-built templates for market sizing, competitive positioning and break-even analysis. All of these belong to the Excel model that Claude creates in the case interview practice example on Claude Academy.